Pixel coordinates are a brittle way to point at something on a web page, since they break when a window resizes. Anthropic's Browser Automation Demo (`browser-use-demo` in the claude-quickstarts repository) handles the problem with element references. JavaScript utilities in the demo produce an identifier for page elements so that targeting stays reliable on different screen sizes, and that identifier is called a `ref`.